Before lunch, Dmitri starts a documentation cleanup with Claude Code in auto mode in his terminal. One of the files is reached through a symbolic link, and Claude stops to ask before writing to it. He is away for an hour and expects to find nothing done.

Claude Code 2.1.361 (January 6, 2027) changed this case. In auto mode in the terminal, after 4 idle minutes at the prompt for a symlink write, Claude does the rest of the work first and then asks again. Dmitri returns to find the other files handled and the symlink question waiting for his answer.

Someone who doesn't want Claude to move on after the idle period can turn the behavior off with an environment variable:

```bash
export CLAUDE_CODE_DISABLE_AWAY_TIMEOUT=1
```